**Q: I'm fully updated, but Claude Code still shows ``Invalid `encrypted_stdout` in `encrypted_code_execution_result` block``. Wasn't this supposed to be retried automatically?**

Not this one. The automatic retry added in Claude Code v2.1.282 covers only the three web search wordings (`encrypted_content`, `encrypted_index` and `Failed to decrypt web search result content`). The `encrypted_stdout` wording names the encrypted output of a hosted code execution program that read web search results. It has no such recovery, so the message still reaches you.

You have two ways out. Run `/rewind` to step back to a checkpoint before the turn that added the content, or run `/clear` to start a conversation without it. Use the same options when a web search decryption error persists. Behind a proxy or gateway, report the error to its operator.